**Finding out why a subagent halted**

A subagent in a Claude Managed Agents (beta) multiagent session appears, begins working and then waits, and the client wants to know the cause. The appearance is `session.thread_created`, which gives the thread's `session_thread_id` and `agent_name`. The start of activity is `session.thread_status_running`. The explanation comes with the wait: once the agent is awaiting input, the primary stream shows `session.thread_status_idle`, and that event's `stop_reason` says why the agent stopped.